The absence of an error doesn't prove that a conversation kept its reasoning after changing models. Reverting a conversation from Claude Fable 5.2 to Claude Fable 5.1, for instance, drops the reasoning silently. The rules of preserved thinking across models determine which switches retain it. They apply in the same way to Claude Fable 5.2 and Claude Mythos 5.2, and they are worth confirming ahead of any move in either direction.